**Q: Claude for Foundation Models in Swift: what should my do/catch look like?**

Put the session call inside `do`, list the specific `ClaudeError` cases you want to handle, and end with a general `catch`. `ClaudeError` is the type this beta package (`ClaudeForFoundationModels`, built for the OS 27 betas) uses for provider errors that don't map onto Apple's `LanguageModelError`.

```swift
do {
  let response = try await session.respond(to: prompt)
  print(response.content)
} catch ClaudeError.missingCredential {
  // Prompt for an API key.
} catch {
  // Foundation Models errors (guardrails, context length, decoding) and transport errors.
}
```

Here `session` is a `LanguageModelSession` created with a `ClaudeLanguageModel`. The specific case comes first, so a missing credential gets its own handling, and the final clause takes whatever the earlier one did not match. These APIs may change before general availability.